To see what a parent organization spends and uses as a whole, ask its owner or one of its admins to make a key on admin.claude.com: **Identity and access**, the API keys page, **Create key**, then a name and a scope. It can't be done without Centralized Management, nor when the parent has no organization on the Claude Enterprise plan. The scope to select for this parent-level key is `read:analytics`.